Both of the signing certificates that Anthropic lists for Claude Desktop on third-party (3P) on Windows, issued in October 2026 and October 2025, carry the same name: `Anthropic, PBC`. A rule that matches on this name therefore applies to either one. For the agent helper, the binary that the app launches for chats, tasks, and Code sessions, the rule type that works this way in AppLocker is the publisher rule, and it should be chosen over a path rule.